Brian Impact Foundation uses Claude to accelerate its review of fellowship applications, which Anthropic's case study says enables the nonprofit's team to study every applicant deeply. Project director Soomin Syd Kim put a number on the result: "We tripled the number of reviews for each candidate." The case study summarizes this as 3x more reviews per candidate.